**What apk leaves to clean up when Claude Code is removed**

Three things need to go on a machine where apk installed Claude Code: the package itself, a line in `/etc/apk/repositories` that contains `downloads.claude.ai/claude-code/apk`, and the key stored at `/etc/apk/keys/claude-code.rsa.pub`. Clearing the repository line and the key is part of the procedure, alongside deleting the package. The complete apk uninstall sequence for Claude Code reads:

```sh
apk del claude-code
sed -i '\|downloads.claude.ai/claude-code/apk|d' /etc/apk/repositories
rm /etc/apk/keys/claude-code.rsa.pub
```